**Is one Keycloak client per realm enough for Managed Agents?**

*One realm, one self-hosted Claude Managed Agents deployment, one MCP server. Done after the deployment's client?*

That depends on whether the MCP server introspects tokens. If it doesn't, skip the extra client. If it does, two additions are required:

* A second client in the realm, with **Client authentication** on and **Standard Token Exchange** off.
* On every client scope, a second **Audience** mapper with that client in **Included Client Audience**. It sits next to the first mapper, which has the MCP server's URL in **Included Custom Audience**.

Introspection also matters when you stop an agent. After its user is disabled, an issued token can work for 5 more minutes unless the MCP server introspects the token each time.